While Claude Code was working on his web app, Omar saw a box appear asking whether he wanted to install a plugin. He had not asked for one and wanted to know where the suggestion came from before agreeing.

This is Claude Code's **Plugin recommendation** dialog, triggered when a command-line tool that Claude ran writes a `<claude-code-hint />` tag. It lists the plugin, its marketplace and a description:

```text
The example-cli command suggests installing a plugin.

Plugin: example-cli
Marketplace: claude-plugins-official
Description: Official integration for example-cli deployments
```

The command named in the first line is the first word of the shell command Claude ran. Omar can compare it with the plugin being offered and spot a mismatch, such as a recommendation that does not fit the tool that made it.